**Q: Which S3 prefix do I watch during EFS testing on Claude Platform on AWS, and when is it safe to go live?**

Watch two prefixes, `slab/` and `safeguards-data/slab/`, in the bucket selected under **Sealed Safety Data storage**. With Enterprise Frontier Safeguards (EFS, beta), new objects land under one of them once your bucket selection has taken effect and you've sent test requests containing nothing sensitive. Note when the first new object arrives, let 10 minutes pass from that moment, and only then send real traffic.

A shared bucket is the exception. If another workspace already sends data there, new objects don't show that this workspace's change took effect. In that case, ask your Anthropic account team before sending real traffic.